**Is an ID strictly required to tag a classic claude.ai project? One project hasn't turned up in anything I can export.**

You need the ID for the project tag endpoints, but there is another route. Anyone who can edit the project can add the tag directly in claude.ai, so ask one of its editors.

A classic project can be missing from your lists for ordinary reasons. The spend CSV export includes only projects with spend in a period of up to the last 30 days, and Get Chat Project Usage in the Claude Enterprise Analytics API includes only classic projects with chat activity in the requested period. Project tags are in beta, with the header `ce-project-tags-2026-10-09`.